**`Content.ofString()` for Java tool results**

`BetaToolResultBlockParam.Content.ofString()` wraps text in the type that a Java tool function has to return, `BetaToolResultBlockParam.Content`. The function belongs to a `BetaRunnableTool` in the Claude Java SDK's tool runner (beta), which runs tools when Claude calls them. Its argument is Claude's input already parsed into an instance of the tool's input class, so fields are read directly.

```java
@JsonClassDescription("Greet a person by name")
static class Greet {
    @JsonPropertyDescription("Name of the person")
    public String person;
}

BetaRunnableTool greet = BetaRunnableTool.of(
    Greet.class,
    input -> BetaToolResultBlockParam.Content.ofString("Hello, " + input.person));
```